**What actually tells the Claude Messages API "summarize this" rather than "reply to this"?**

The `compaction` field does. Adding `"compaction": { "type": "summarize" }` to the body turns a Messages API request into a compaction request. For keep-tail compaction, the beta pattern that preserves recent turns verbatim, send that field with only the older messages. In the Python SDK it is a keyword argument:

```python
summary = client.beta.messages.create(
    model="claude-opus-5-6",
    max_tokens=16000,
    betas=["compact-2026-09-04"],
    messages=older,
    compaction={"type": "summarize"},
)
```

Here `older` is the part of your history before the cut. The beta header `compact-2026-09-04` belongs on two requests: this one, and the request that continues the conversation after the returned compaction block.